**Coming from the Messages API, every model upgrade meant revisiting `max_tokens` and `thinking`. What values should I set for them on my managed agent?**

None. Claude Managed Agents (beta) manages `max_tokens`, `thinking`, and the conversation history for you, so a move to a new model leaves you nothing to change there. That holds whatever your SDK calls them: `maxTokens` in Java and PHP, or `MaxTokens` and `Thinking` in C# and Go.

Your attention belongs on what you do control. That means the agent's prompts, the settings inside its `model` field (`effort`, `speed`, and `inference_geo`), and its advisor model if it has one. For background on how the new model behaves differently, read that model's migration guide.